**What to clone, which revision, and where**

A custom clone script for a Claude Code self-hosted environment (public beta, Team and Enterprise plans) has three questions to answer, and the runner supplies each answer to the `checkout` hook through the environment. The destination, an absolute path, is in `CLAUDE_RUNNER_CHECKOUT_PATH`. The revision may be a tag, a branch, a commit SHA or a full reference such as `refs/pull/<number>/head` or `refs/heads/<branch>`, and is blank when the repository's default branch is wanted; it arrives as `CLAUDE_RUNNER_REPO_REF`. The address to clone, after `--git-ssh-rewrite` and `--git-host-rewrite` take effect, is `CLAUDE_RUNNER_REPO_URL`.